Amazon Bedrock (bedrock-runtime) limits token counting to four Claude models: Claude Opus 4.6, Claude Opus 4.5, Claude Sonnet 4.6 and Claude Haiku 4.5. Token counting estimates how many input tokens a message contains before it is sent. Models outside that list, such as Claude Opus 4.7 or Claude Opus 5.6, have no token counting support on bedrock-runtime. The restriction is specific to this platform, since the separately listed Amazon Bedrock covers all models.